Mapping approved logos, color roles, typography and reusable assets is part of reviewing a Canva Brand Kit in one of the workflows that Automations.app offers for Claude. The workflow ships in the Claude marketplace plugin Canva Design Skills - Automations.app, and the skill that does the review and the mapping is canva-brand-kit-review.